**Q: I've paid for Claude for three months without a VAT ID on file. Once I add it, the old invoices get updated with the number too, right?**

No, those three invoices will stay as they are. You can add or update a Tax or VAT ID on a paid Claude account after signup, but changes to billing details take effect only for future billing cycles. Previously completed invoices cannot be updated retroactively. To get the ID in place for upcoming cycles, open Settings > Billing, click the "Update" button next to your payment method, enter the ID in the payment update form, and save your changes.